Staying focused on building while a bug is investigated is the division of labor that Anthropic described in its October 28, 2025 article "Fix software bugs faster with Claude." The developer explains the issue they are facing, then works with Claude on a whole-codebase analysis, on following the problem from file to file, and on putting targeted fixes in place. The investigation itself, the article says, falls to Claude Code, the command line tool that has to be installed before this workflow begins.